Feedback data, in Anthropic's commercial retention policy, is the data associated with a feedback submission that a user sends to Anthropic. Using the thumbs up/down button is one way to submit feedback, and sending a bug report is another. When a user of a commercial product such as Claude for Work provides feedback, Anthropic retains the data associated with that submission for 5 years.